Putting the current time at the very top of a long system prompt looks harmless, yet the value changes from one Claude API call to the next. Dynamic content placed above the cache breakpoint (the end of the cached part of the prompt) causes a cold read, and the wait that caching was supposed to remove is still there. The fix is ordering: unchanging instructions and documents first, varying values afterward. This static-first layout is how prompt caching should be set up for a long, repeatedly read prompt.